**Q: Can a Claude Code workflow loop, or is it one pass only? I want my type errors gone.**

It can loop. A dynamic workflow is a script that Claude writes and a runtime executes, and the script itself holds the loop. In the "keep fixing until a check passes" shape, the workflow runs a checker, fixes whatever failed, and repeats until the check passes or progress stops. For TypeScript errors, the prompt looks like this:

```text
use a workflow to run tsc --noEmit and keep fixing the reported errors until the type check passes or two rounds in a row make no progress
```

That prompt gives two exits: a clean type check, or two consecutive rounds without progress. Pro users need to switch on Dynamic workflows in `/config` beforehand.